`page` looks as if it should hold a number, but on Claude Managed Agents (beta) list endpoints it holds an opaque cursor, a value that the client copies without interpreting. That value comes from a previous response, from either its `next_page` field or its `prev_page` field. Once a response has `next_page` set to `null`, no more results remain and there is no further cursor to send forward.

```
GET /v1/sessions?page=<next_page value from the previous response>
anthropic-beta: managed-agents-2026-04-01
```